Your own logs can count the end-customer requests that left without a user profile ID, but they can't show what reached the Claude API. A pair of otherwise identical requests through each code path fills that gap. If the one with a bad ID succeeds, the API isn't reading the ID on that path. If it returns a `400` while the one with a real `uprof_` ID succeeds, the ID is being read. For the bad value, use a malformed ID such as `not-a-profile`.